**Exit codes 134 and 132 from the Claude Code installer**

Exit codes 134 and 132 can appear in the message `Installation was killed before it could finish (exit code <N>)`, which the Claude Code install script for macOS and Linux prints when a signal ends the `claude install` step. Code 134 on macOS corresponds to the `dyld: cannot load` problem. Code 132 corresponds to the `Illegal instruction` problem. The match for 134 holds on macOS only; on Linux, 134 should be reported in a GitHub issue.